**When Claude's lookup tool finds text that the answer should cite**

Consider an assistant built on the Claude API with a tool that searches a product manual. Claude calls the tool, the developer's code fetches the matching paragraphs, and the final reply should show which text it cited. The paragraphs can be returned within the tool result itself, packaged as `search_result` blocks. Citations then arrive attached to the text blocks of the response, which a program using the Anthropic Go SDK reads from the `Citations` field of `anthropic.TextBlock`.